`issuer_url` is a field of a Claude API federation issuer (the beta `BetaFederationIssuer` object), which records an external OIDC identity provider trusted for the RFC 7523 jwt-bearer grant. Its value must match the `iss` claim of the JWT exactly. With the following value, for example, the JWT's `iss` claim has to be that same string:

```json
"issuer_url": "https://token.actions.githubusercontent.com"
```